**`text`, `image`, `browser_state`: the three member result blocks**

These are the only content block types that the Claude API accepts in a result answering a member call of the browser use tool (`browser_toolset_20260801`). A `text` block holds output such as page text, an accessibility tree, or an acknowledgment. An `image` block holds a screenshot or `zoom` capture. A `browser_state` block reports tabs and state changes. One result can combine them, for instance a screenshot, a short line of text, and a state block. Any other block type triggers `invalid_request_error`.